**Q: When is it worth having Claude Code plan first instead of just coding?**

Use Plan Mode for three kinds of work: planning complex changes, doing a safe code review, and handling multi-step implementations toward a feature. Plan Mode is a Claude Code mode in which Claude reads files and runs shell commands to analyze the codebase without editing your source files, then returns a detailed plan. It lets Claude dig into the details of what you want to achieve before executing on any code. Multi-step feature work, which is a common request, is where it excels. To turn it on, press Shift + Tab until the status bar shows "plan mode on".